**Q: I'm new to security operations and keep hearing "triage agent". What is that, and what access would it have?**

In Anthropic's post "Preparing your security program for AI-accelerated offense", a triage agent is a model placed at the front of the alert queue, so that every inbound alert gets an automated first-pass investigation before any human sees it. Its access is limited. It gets read-only access to your Security Information and Event Management (SIEM) platform and a well-scoped set of query tools. With those, Anthropic says, the agent can direct your attention to the alerts that most need human judgement. The advice is part of the post's recommendation to shorten incident response time.